**"That doesn’t look like a claude.ai export" on versions before 4.23118.0**

"That doesn’t look like a claude.ai export" has a second trigger in Claude Desktop on third-party (3P) versions before 4.23118.0: it can appear after you click **Import** on the wizard's **Review** step, and the export can still be valid. Have the app download the current Claude CLI binary, the helper program that runs imports, and then import again. If you got the export by signing in to claude.ai, fetch it again first, because closing the wizard deletes it.